Two situations call for editing the standard AWS KMS policy used with Claude's customer-managed encryption keys (CMEK). In the first, the key is already protecting Claude data and its policy is being replaced, so the three usual statements need one more beside them. In the second, the key should serve only certain workspaces, which is done by listing their compartment IDs.